A legal operations lead finds that a type of claim her team keeps seeing has no ready-made list of things to prove. The element template library of the claim-chart skill, in the litigation-legal plugin of Anthropic's claude-for-legal repository, says that it is not exhaustive and sets three steps for a new cause of action or defense:

1. Map the elements from the controlling pattern instruction, statute or Restatement.
2. If the template is likely to recur across matters, add it to the library with a citation.
3. Note the jurisdiction caveat: where the elements vary, say so and give one representative alternative formulation.

Her claim recurs, so it qualifies for the second step, and the new entry goes into `litigation-legal/skills/claim-chart/references/element-templates.md`. Like the existing entries, it remains a baseline and not an authority.